**Choosing the AWS region for a regional Claude call on Bedrock**

Two settings have to agree when Claude is called through a regional endpoint (CRIS) on Amazon Bedrock's `bedrock-runtime`: the AWS region that receives the request and the geography named at the start of the model ID. Sending to `ap-southeast-2` fits a model ID beginning with `au.`, while sending to `us-west-2` fits one beginning with `us.`. A developer who changes a model from `us.` to `au.` therefore also changes the client's region, so that it lies inside what the regional prefix covers.